Two teams at a software agency compare their rate-limit listings, and Arjun notices that his workspace's entry names fewer models than his colleague's entry does. His code also fails when it loops over the model list of an entry for files.

Both results follow from how the `models` field works in the Claude API's List Workspace Rate Limits response. On a WorkspaceRateLimit entry, `models` lists the model names that the entry's limits apply to, including aliases. The list covers the models that this workspace has access to, so it can differ between workspaces.

The field is an array of strings or `null`, and it is `null` when `group.type` is not `"model_group"`. Arjun fixes the loop by checking `group.type` before reading `models`. When he wants only model entries, he requests `group_type=model_group`, and he reads each workspace's own list without reusing another workspace's.